A novel-writing assistant on the Claude API handles two files: a style sheet that each author uploads and wants obeyed, and the company's own editorial rulebook. After reading about prompt injection, the developer plans to route both through file-reading tool calls.

Neither file needs that. Placement depends on who controls the text and whether the user expects Claude to follow it. A file the user expects Claude to follow, like the author's style sheet, can go in a user message. An instruction file that only the developer controls, like the rulebook, can go in a system message, which Claude follows as the developer's own instruction.

The rule that text goes only in a `tool_result` block covers a third case: an instruction file that others can change, or stored memory, that the user would not expect Claude to trust.